**Worked example: a suspected material problem at a plant on Infor M3**

Suppose a plant uses the Claude for Manufacturing plugin with Infor M3 as its ERP. A nonconformance report exists and cites a requirement, and the root-cause-capa skill is investigating it.

*Tracing the lot.* Infor M3 receipts have no lot on them. The skill therefore tells Claude to ask which receipt the suspect lot came from. Until that is confirmed, the lot-to-receipt link is handled as unverified.

*Building the chains.* Claude constructs several candidate causal chains. One might run through the purchased material and another through a tool change. Every link in each chain carries its own evidence for and its own evidence against. The chains are ordered by evidential strength, and each one names the test that would confirm it or kill it.

*Raising the flag.* Assume that the material chain ranks first. Because the leading candidate points at purchased material, the skill raises the supplier-caused flag for Chain 5. That flag starts a sourcing action.

*Drafting the report.* The 8D is a corrective action report with sections D1 through D8. Claude fills in D1 to D5 and D7, while D6 and D8 remain placeholders.

*Preparing the customer pack.* Redactions for the customer version appear as a diff that a person can review, and that diff must be approved before anything leaves. The skill's quick start puts it this way:

```
→ Customer pack: redact as a reviewable diff, approved before anything leaves
```